Companies that need to write and share documentation and internal knowledge with their customers, their own teams, and AI agents can do so on a knowledge platform called Mintlify. On the Claude Marketplace at claude.com/marketplace, the heading for this product reads "Self-Updating Documentation Platform | Powered by Claude". Its audience therefore includes software agents as well as human readers inside and outside the company.